**The model called a tool whose backend hadn't connected yet, even though I marked it `defer_loading: true`. Our requests include the tool search tool. What went wrong?**

Deferring didn't hide it. On the Claude API, the tool search tool can find a deferred tool, and that tool can then be called. When search is in the request, keep a tool out of `tools` until it is available.

On the turn it becomes available, append it with `defer_loading: true` and announce it with a `tool_addition` block in an appended `role: "system"` message that follows a user message (beta `mid-conversation-tool-changes-2026-07-01`). That addition is safe on preserved-thinking models such as Claude Fable 5.2, which check earlier `thinking` blocks against what was sent, because an unreferenced deferred tool is outside the comparison.